**Stopping connector suggestions without disconnecting anything**

A Claude user can end connector suggestions and keep every existing connector (MCP server for an app or service) connected. With the setting disabled, Claude no longer looks through the Connectors Directory for something to suggest, and new chats no longer include the prompt to choose between connectors. Re-enabling it restores suggestions in new chats. The setting starts out enabled and is found in the Claude desktop app or on claude.ai under **Settings > Capabilities**, as the **Connector search** toggle.